**Keeping agent conversations when containers disappear**

Lena runs an agent in short-lived containers, and each conversation history vanishes with its container. Her stopgap is a script that copies files out just before shutdown, and it sometimes runs too late.

Version 0.2.113 of the Claude Agent SDK for TypeScript added the `sessionStore` option for this need. It was released as alpha. The option is accepted by `query()` and by the session helper functions, and it mirrors session transcripts to external storage.

The release supplied several pieces to build with. The `SessionStore`, `SessionKey` and `SessionStoreEntry` types describe the store, its keys and its entries. `InMemorySessionStore` is a reference implementation that Lena can study before writing a store for her own backend. For the sessions she has already saved, `importSessionToStore()` migrates existing sessions into a store.